**A teammate archived one of our federation issuers. I thought archiving just tidied up the list, so our federation rules should keep working?**

They won't. In the Claude API, a federation issuer is an external OIDC identity provider that your organization trusts for workload identity federation. Once its `archived_at` field is set, all rules that reference that issuer reject token exchange. The effect covers every referencing rule, so any workload that exchanges tokens through one of them is refused.

To confirm the state, look at the `FederationIssuer` object: `archived_at` holds either a date-time or null, and `archived_by_actor_id` holds the tagged ID (`user_` or `svac_`) of the actor that archived it.